**Timeline: the fictional incident INC-2023 in Anthropic's On-Call Kit**

The GitHub repository anthropics/oncall-kit carries a corpus of incident threads as test fixtures, meaning sample data kept for testing. They sit under `test-fixtures/corpus/threads/`. One of them, `INC-2023.md`, is dated 2026-05-21, and its heading marks it "FICTIONAL — test fixture", so nothing in it describes a real outage. The thread runs in this order:

1. **Alert, 02:24.** An account named alerts-bot reports that `runner-capacity` is firing and points to the #ci-alerts channel.
2. **Acknowledgement.** The responder in the thread, Dan Kovac, replies "on it."
3. **Read-only investigation.** He lists his checks: `runner.available` by pool, the autoscaler logs, and one command. The line ends with the note "(read-only)".

   ```
   kubectl get nodes | grep NotReady
   ```

4. **Comparison.** He checks the node image and driver versions against the last known good ones.
5. **Root cause.** He reports "node pool exhausted during release week."
6. **Fix.** He writes that he scaled the pool.
7. **Resolution, +28m.** He posts "metrics back to baseline. resolving."

The file is short: one bot message followed by six from the responder. It still covers a whole on-call incident, from the first alert through investigation, cause and fix to closure, and the closure comes once the metrics have returned to baseline. The repository describes itself as a reference implementation that is not maintained and does not accept contributions.